**`ANTHROPIC_BASE_URL` points at our gateway. How do I get Claude Code to forward trace context anyway?**

Set `CLAUDE_CODE_PROPAGATE_TRACEPARENT=1`, provided your proxy accepts unrecognized headers. That condition is the thing to check first, because the trace context on model requests is carried in a `traceparent` header.

```bash
export CLAUDE_CODE_PROPAGATE_TRACEPARENT=1
```

With Claude Code's beta distributed tracing active, this one variable passes W3C trace context to three places: model requests, MCP requests over `http` and `sse`, and local commands such as Bash or PowerShell, which receive it in the `TRACEPARENT` environment variable. Without it, MCP requests and local commands get context only when `ANTHROPIC_BASE_URL` is unset or points at the Anthropic API.